`actor` is the field of a Claude Code Usage Report record that names the user or API key behind the Claude Code actions. For a person, it is a `UserActor` object whose `type` is always `"user_actor"` and whose `email_address` identifies them. Usage through an API key takes a different shape, with `type` set to `"api_actor"` and an `api_key_name`. The report comes from the beta Claude API endpoint `GET /v1/organizations/usage_report/claude_code`.

```json
"actor": {
  "email_address": "user@example.com",
  "type": "user_actor"
}
```